Release jobs for a cinema showtimes app run behind a GitHub environment named `production`, and the team wants those jobs alone to call the Claude API. Ordinary pushes and pull requests should stay out. Nobody is sure how Anthropic could tell the runs apart.

Workload Identity Federation (WIF) can, because GitHub's signed identity token carries a `sub` (subject) claim encoding the repository and the trigger. Its trailing segment depends on the event:

| Event | `sub` format |
|---|---|
| Push to a branch | `repo:<owner>/<repo>:ref:refs/heads/<branch>` |
| Pull-request run | `repo:<owner>/<repo>:pull_request` |
| Environment-gated deployment | `repo:<owner>/<repo>:environment:<name>` |

An Anthropic federation rule matches against this claim to determine which workflow runs can authenticate. For the cinema team, the relevant form is the third one, so the rule's `subject_prefix` becomes `repo:your-org/your-repo:environment:production`. Pushes and pull-request runs present subjects with different endings, which that prefix does not match.